**`/reload-plugins` after a Claude Code plugin rename**

`/reload-plugins` is a command entered inside a Claude Code session. Marketplace maintainers point users to it after renaming a plugin through the `renames` map in `marketplace.json`, the map that links former plugin names to current ones. If a user reports `Plugin "<name>" not cached at <path>` for the renamed plugin, have them run:

```
/reload-plugins
```